Rafael finished a freelance job and is tidying his laptop. He has been hunting through hidden folders for whatever Claude Code saved about that repository, and he isn't confident he found everything.

`claude purge [path]` replaces the hunt. This Claude Code command deletes a project's local state, such as transcripts, task lists, debug logs, file-edit history, prompt history lines, and the project's entry in `~/.claude.json`. Since it deletes data, Rafael previews the result first:

```bash
claude purge ~/work/repo --dry-run
```

He can then rerun it without `--dry-run`. Adding `-i` or `--interactive` asks him to confirm each item, while `-y` or `--yes` skips confirmation. If he leaves out the path, Claude Code shows an interactive list to pick from, and `--all` extends the purge to every project.